Meeting notes in Markdown, a log saved as .txt, and a table exported as .csv are all plain text, and Claude can take them as documents just as they are. Each file is uploaded to the Files API, and the resulting `file_id` goes into a `document` block of a Messages API request. For all three extensions, the upload's MIME type is `text/plain`.